A major version upgrade of the Anthropic Python SDK is how an application moves to a new Claude API version. Every request to the Claude API uses an API version, and the `anthropic` package uses the one that was current when its major version was released. Since a minor upgrade keeps the same major version, it leaves requests on the same API version.